**I'm new to Managed Agents. How does the daily-brief agent get connected to its memory?**

Through the `resources` list in its deployment file. The daily-brief quickstart in anthropics/claude-quickstarts attaches each memory store as one entry in the frontmatter of `agents/daily-brief/deployment.md`, and every entry has three parts. `path` points to the store's YAML file, `access` is either `read_only` or `read_write`, and `instructions` is a short text for the agent about that store. The quickstart attaches two stores:

```yaml
resources:
  - path: ./memory_store_preferences.yaml
    access: read_only
    instructions: The reader's preferences. Re-read them every run. Never write here.
  - path: ./memory_store_state.yaml
    access: read_write
    instructions: Your state. Bookmarks, ledger, notes, proposals, and run records.
```

The first holds the reader's preferences, and the second holds the agent's own state.